**Q: I research products nearly every week and I'm tired of retyping the same instructions into Claude in Chrome. Is there a way to reuse them?**

Ask Claude to save your workflow as a skill. In Claude in Chrome, a skill saved this way holds the directions for a task you repeat, such as reading product pages, focusing on certain specs and building a comparison table in a Google Doc. The next time you are comparing options, type "/" and select the skill, and Claude follows the same directions. If you still have the classic side panel, you can save the workflow as a shortcut instead, using the shortcut icon below a previous prompt.